A design system overhaul spanning 100 UI components is one customer result in Anthropic's October 27, 2026 article on Claude Code on Google Cloud. Work that would normally occupy an engineer for a week was done by Claude Code in minutes, Anthropic reported, for a team at Delivery Hero. Another result concerned who can build: non-engineers were creating internal tools in minutes rather than days, while engineers also worked faster. That account came from the article's description of Shopify.